**Two ways to answer a directory query about an MCP skill**

When a folder listing is needed for a skill whose files are already enumerated in its entry, a Model Context Protocol (MCP) host is permitted, though not required, to build the answer from that file manifest. Dynamic skills, which have generated content and no such manifest, and resource trees other than skills are supported by directory reading too. On a server declaring `directoryRead: true` under the Skills extension, the optional method for this is `resources/directory/read`.